**I run a small help desk and pulled our ticket stats. What patterns in the workload suggest handing some of it to an LLM like Claude?**

Look for three patterns that Anthropic's customer support agent guide names as indicators.

The first is a high volume of repetitive queries. Claude handles large numbers of similar questions efficiently, which frees human agents for more complex issues.

The second is a 24/7 availability requirement. Claude can provide support at all hours without fatigue, whereas continuous human coverage can be costly and challenging to staff.

The third is rapid scaling during peak periods. Claude can handle sudden increases in query volume without your hiring and training additional staff.

These signs point toward automating portions of the support process.